An agency that ships Claude Desktop versions on its own schedule has to switch off the app's default self-updating on Macs and Windows computers, and one switch is not enough. In the Claude for Government portal, the Config page setting to turn on is **Block automatic updates**. In the configuration profile of every device that should stop updating, the key to add is `disableAutoUpdates`, shown here for macOS:

```xml
<key>bootstrapUrl</key>
<!-- substitute the Claude for Government host -->
<string>https://<claude-for-government-host>/gateway-api/user/bootstrap</string>
<key>disableDeploymentModeChooser</key>
<string>true</string>
<key>deploymentMode</key>
<string>3p</string>
<key>disableAutoUpdates</key>
<string>true</string>
```

Nothing changes until Claude Desktop restarts, and restoring self-updating means reversing the setting and the key alike.